`startup_failure_reason`, the TypeScript Agent SDK result field (v0.3.274 or later) that says why Claude Code refused to start, has several values about the environment:

- `proxy_invalid`: a proxy setting isn't a complete URL.
- `temp_dir_unusable`: the per-user temporary directory is unsafe or couldn't be created.
- `cwd_unavailable`: the working directory was deleted, moved, or can't be read.
- `cli_version_too_old`: this Claude Code version is below the minimum Anthropic requires.
- `shell_tool_missing`: on Windows, Git Bash is missing, and PowerShell is missing or turned off with `CLAUDE_CODE_USE_POWERSHELL_TOOL`.